**Q: Fewer than 2% of turns exceeding a cap sounds harmless. Why would I give Claude Fable 5.2 more than 16,384 `max_tokens`?**

An attempt contains many turns, and a single long one ends the whole attempt. On Anthropic's internal repository-task benchmark, only 1.7% of Claude Fable 5.2's turns passed 16,384 tokens when the cap was higher, yet a 16,384 cap ended most attempts. Results at default effort on the Messages API, at list prices:

| `max_tokens` | Attempts ended by cap | Solved | Cost per solved task |
| --- | --- | --- | --- |
| 16,384 | 85% | 20.3% | $27.96 USD |
| 64,000 | 2% | 77.4% | $24.42 USD |
| 128,000 | 0% | 78.2% | $24.52 USD |

The first row averages two runs; the others are single runs.